**Hand-rolling an SSE parser for Claude streaming. What events come through for a text reply, and in what order?**

A Claude Messages API request with `"stream": true` returns Server-Sent Events (SSE). For a text response, the order is:

1. `message_start`
2. `content_block_start`
3. `content_block_delta`
4. `content_block_stop`
5. `message_delta`
6. `message_stop`

Every event consists of an `event:` line giving its name and a `data:` line containing JSON. The JSON has a `type` field equal to the event name, as these two events show:

```
event: content_block_stop
data: {"type":"content_block_stop","index":0}

event: message_stop
data: {"type":"message_stop"}
```

The three `content_block_` events sit in the middle, between the opening `message_start` and the closing pair of `message_delta` and `message_stop`.